# Comparison: Two Stop Hooks in plugin-dev's Hook Patterns

"Common Hook Patterns", a reference in the hook-development skill of the plugin-dev plugin (repository anthropics/claude-plugins-official), has two patterns that check work before Claude Code stops: Test Enforcement and Build Verification. Both attach to the Stop event, use the matcher "*", and are prompt-based, meaning the hook has "type": "prompt" and carries written instructions instead of a command to run.

**What sets off the check.** In both, it is code modification, identified by use of the Write/Edit tools.

**What is verified.** Test Enforcement reviews the transcript to confirm that tests were executed. Build Verification confirms that the project was built, with npm run build and cargo build named as examples.

**What happens when the check fails.** The test hook blocks with the fixed reason 'Tests must be run after code changes'. The build hook blocks and requests a build.

**Purpose.** Test Enforcement is for enforcing quality standards and preventing incomplete work. Build Verification is for catching build errors before committing or stopping work.

The test prompt reads:

```
Review transcript. If code was modified (Write/Edit tools used), verify tests were executed. If no tests were run, block with reason 'Tests must be run after code changes'.
```

The build prompt reads:

```
Check if code was modified. If Write/Edit tools were used, verify the project was built (npm run build, cargo build, etc). If not built, block and request build.
```

**Using both.** The reference's combined example, meant for multi-layered protection and automation, folds the two checks into one Stop prompt, "Verify tests run and build succeeded". That hook shares a configuration with two PreToolUse prompt hooks ("Write|Edit" for file write safety, "Bash" for command safety) and a SessionStart command hook that runs load-context.sh.